It is Priya's second week on the help desk of a collaboration tool, and users on the top plan keep getting bounced back to the sign-in page. She wants Claude to prepare a handoff but has no single customer to name, because the whole tier is affected.

She does not need one. The customer-escalation skill in Anthropic's customer-support plugin is invoked like this:

```
/customer-escalation <issue description> [customer name or account]
```

The square brackets mark the customer name or account as optional, so an issue description alone is enough. One of the skill's usage examples matches her case, where SSO means single sign-on:

```
/customer-escalation SSO login loop affecting all Enterprise customers
```

When one account is involved, the name can be included, as in `/customer-escalation API returning 500 errors intermittently for Acme Corp`.